Vobarilizumab, ozoralizumab, Neoleukin-2/15 and the taldefgrobep alfa adnectin domain all sit among the 16 marketed or clinical references of the Binder Gauntlet developability panel. The back-tests page lists vobarilizumab, a bispecific single-domain protein, as stopped after phase 2, and the trivalent single-domain ozoralizumab as marketed in Japan. Neoleukin-2/15, a de novo interleukin-2 mimetic, is the parent of a clinical candidate discontinued in phase 1. The adnectin domain (residues 244–340) comes from an Fc fusion whose phase 3 missed its primary endpoint. All four statuses are public record, not re-verified.